**Folder names for a new `ant apply` repo? Starting from empty.**

Give each kind of Claude API resource its own directory:

```text
agents/
environments/
memory_stores/
deployments/
vaults/
skills/
```

Files in `vaults/` need `ant` CLI version 1.34.0 or later, while `ant apply` itself needs 1.30.0 or later. The `skills/` name is a convention: each skill is its own directory with a `SKILL.md` at its root, and those directories usually sit under `skills/`.

You can apply a single file or the whole project:

```bash
ant apply agents/summarizer.md   # one file
ant apply .                      # the whole directory
```

After `ant apply .`, the lockfile `claude-lock.json` has one entry for every file in the project. Run the command from the repository root, because the first run writes the lockfile to the directory that you run it from.